# Worked Example: Displaying Captions in a Zoom Video SDK for Web App

Suppose a developer is adding a caption panel to a web app built on the Zoom Video SDK for Web, for a user who speaks French. The approach below draws on the Zoom plugin's live transcription guide in Anthropic's knowledge-work-plugins repository.

Once the user has joined the session, the app enables live transcription with `startLiveTranscription()` and sets the speaking language so the system knows which language it is hearing:

```javascript
import { LiveTranscriptionLanguage } from '@zoom/videosdk';

const transcriptionClient = client.getLiveTranscriptionClient();
await transcriptionClient.startLiveTranscription();
await transcriptionClient.setSpeakingLanguage(
  LiveTranscriptionLanguage.French
);
```

Transcribed words arrive through the `caption-message` event, which fires whenever transcription text is received. Its payload includes the text, the speaker and a flag named `done`. That flag decides how the panel should treat each message. With `done=false` the text is an interim result that is still updating, and with `done=true` it is the final transcription.

```javascript
client.on('caption-message', (payload) => {
  const { text, displayName, done } = payload;

  if (done) {
    addFinalTranscription(displayName, text);
  } else {
    updateInterimTranscription(displayName, text);
  }
});
```

While the user is speaking, interim messages update the line in place. When a message comes with `done` set to true, the panel displays it permanently.

To keep track of the captioning setup as well as the words, the developer also listens for `caption-status`. This event fires when status changes, and its payload carries the language and the enabled state.